**Q: My entrypoint script copies the mounted JWT into an environment variable at boot, for Claude API federation. The file gets rotated later. Is copying it the recommended approach?**

For a token that rotates on disk, give the Anthropic SDK the path instead of the contents:

```bash
export ANTHROPIC_IDENTITY_TOKEN_FILE="/var/run/secrets/anthropic.com/token"
```

The SDK rereads that file on every Workload Identity Federation exchange, so a projected token that your platform replaces is always current when it is sent.

`ANTHROPIC_IDENTITY_TOKEN` holds the literal JWT string, such as `eyJhbGciOiJSUzI1NiIs...`, so your script's copy is whatever the file contained at boot. That variable is meant for platforms that inject the identity provider's token as an environment variable rather than a file. One of the two variables is required.